**Building my first chat app. When Claude won't answer something, what actually comes back over the wire?**

A successful response comes back. Safety classifiers report the decline as a normal HTTP 200 from the Claude Messages API, not as an error, and the signal is `stop_reason: "refusal"`. The `stop_reason` field is on every successful response and says why generation ended, so that's the place to look. Next to it, the `stop_details` object identifies the policy category that triggered the refusal.

With the Python SDK:

```python
import anthropic

client = anthropic.Anthropic()
response = client.messages.create(
    model="claude-opus-5-6",
    max_tokens=1024,
    messages=[{"role": "user", "content": "[Unsafe request]"}],
)

if response.stop_reason == "refusal":
    print("Declined:", response.stop_details)
```